**The `--from-pr` flag in Claude Code**

`--from-pr` is a Claude Code flag that resumes sessions linked to a specific GitHub pull request (PR), identified by its number or its URL. Claude Code 2.1.27 added the flag on January 30, 2026. In the same release, sessions began to be linked automatically to PRs created via `gh pr create`.